To clear a 400 or 403 restriction error without opening up the sandbox, take the failing Claude API call out of the `limited` cloud sandbox and make it elsewhere. That holds in Claude Managed Agents (a beta, enabled with `managed-agents-2026-04-01`) even when the error text ends by proposing full or unrestricted network access. Following that proposal would let whatever is in the sandbox leave it. The mode that carries this risk, and that should not be chosen as a fix for these errors, is `unrestricted` networking.